Who holds the controls over Claude spending, the admin or the engineers, follows from the deployment. Admins hold them where employees use Claude as a product, and the engineers building on the API hold them where Claude sits behind applications. Most large customers have both arrangements, by Anthropic's account. The distinction is drawn in Anthropic's "A guide to cost visibility and control in Claude" from August 2026.